An IT contractor has been asked to move a small firm's aging Visual Basic 6 application to current technology. He is unsure what to have an AI coding tool do first: start rewriting immediately, or something else.

One documented order of work comes from the Code w/ Claude 2026 session "Era Online: Resurrecting a 1999 MMORPG with Claude Code". The project revived Era Online, a 1999 multiplayer online role-playing game that was also written in Visual Basic 6. The session describes three steps. First, Claude was allowed to explore the original game. Second, Claude built its own tools. Only then came the port to a modern stack. The session description says this port went "with remarkably little friction." The contractor's application is a different program, but the sequence reported for Era Online puts exploration and tool-building ahead of the rewrite.